**Runs rejected at the subscription usage limit**

Once a cloud scheduled task in Claude Code reaches your subscription usage limit, further runs are refused until the usage window resets, unless metered overage is available. The setting that provides metered overage is usage credits. On a Team or Enterprise plan, ask an admin to enable them organization-wide at claude.ai/admin-settings/usage. Otherwise, the place to enable them is claude.ai/settings/usage. They don't lift the hourly caps on starting runs. Cloud scheduled tasks are a research preview feature.